**Members denied but no block recorded after a `503`**

After a `503` on a request to block a directory connector, a Claude Enterprise organization can be left partway: any denials already made to waiting members remain in place, while the block itself is missing. The remedy is to send the same request again, which completes the job. The partial state is possible because the operation runs as separate steps that apply independently. This describes Set Connector Request Block, which is part of the Claude API's Connectors API, currently in beta.